Which request is this, and what happened to it? Code that reads output from the Claude API's Message Batches API (asynchronous request processing) asks both questions of every result. In the Anthropic Python SDK, the label chosen at submission comes back as `result.custom_id`, and one of four outcomes appears in `result.result.type`. An `if/elif` chain handles them on interpreters that predate Python 3.10, where `match/case` is unavailable.

```python
for result in client.messages.batches.results(message_batch.id):
    outcome = result.result.type
    if outcome == "succeeded":
        print(result.custom_id, "done")
    elif outcome == "errored":
        print(result.custom_id, "failed")
    elif outcome == "canceled":
        print(result.custom_id, "canceled")
    elif outcome == "expired":
        print(result.custom_id, "expired")
```